A logistics company connects its shipment-tracking MCP server to Claude through an MCP tunnel in Claude Enterprise. The developer edits the server's OAuth metadata (the published document that describes how sign-in works), and Claude keeps acting on the old version. She looks through claude.ai for a way to flush a cache.

Claude keeps a saved copy of OAuth metadata, and that copy can't be cleared. An edit takes effect when Claude reads the metadata again at a sign-in, so her fix is to wait for that reread.

One group of values sits outside this delay. The issuer and endpoints entered in a Tunnel OAuth configuration aren't affected by the saved copy. If her connector uses that configuration, the stale metadata doesn't decide which issuer or endpoints apply.